An engineering manager at a publishing company oversees three projects that use Claude: a live editing assistant on the Messages API, an agent on Claude Managed Agents, and a nightly job sent as batch requests. All three call slow tools, and he needs to know which ones can let Claude carry on while a result is pending.

The feature he wants is Anthropic's async tools, which let an app tell Claude that a tool is still running and send the result later. Async tools are generally available on the Messages API, which covers the editing assistant. On Claude Managed Agents they are in public beta. In both places they work with Claude Opus 4.8 and newer models.

The nightly job is excluded, because async tools aren't available in batch requests. They also aren't available to some organizations and platforms, a limit that could affect his other two projects.